**Q: Is /call-prep fixed the way it ships? I spent a session in Cowork correcting the output and don't want to repeat that.**

It isn't fixed. A plugin skill like `/call-prep` from the Sales plugin is a starting point. In Claude Cowork you can customize it with your own practices and expertise, or save the work you've just done as a skill of your own. At the end of that session, try:

```
Make what we've done in this task so far into a skill, or edit the /call-prep skill with my feedback.
```

It takes a few minutes of conversation, and from then on the skill runs with your standards.